At least $10,000 in credits was offered by Anthropic to eligible Claude Enterprise organizations, subject to terms. Two time limits govern the offer: a claim must be made by January 15, 2027, and the credits must be spent within 30 days after that claim. The offer accompanied the November 23, 2026 beta launch of Anthropic's pull request review, fix, and approval product, Claude Ship.